**Language numbers for a fixed-language Zoom RTMS transcript**

Spanish is 28, Korean is 21, Japanese is 20, English is 9 and Chinese (Simplified) is 4 when an app tells Zoom RTMS which language a transcript is in. These five are a selection rather than every supported ID. The number goes into the `src_language` field of the `transcript` settings, so `src_language: 20` selects Japanese. The table of IDs appears in the RTMS skill of the partner-built Zoom Plugin for Claude.